The email Anthropic sends about a key or bucket failure under Enterprise Frontier Safeguards (EFS) usually lands with the platform's organization rather than with the customer. Its triggers are a revoked key, a disabled key, and a bucket that fails its daily check. If a customer holds the affected key or bucket, the platform tells that customer, who can then fix the failure in their own cloud account.